**If the first answer is already correct, won't the evaluator just pass it?**

Not in the Claude Cookbook's evaluator-optimizer example (December 2024), an iterative coding loop where one LLM call writes code and another reviews it. The task was to implement a stack with `push(x)`, `pop()` and `getMin()`, all in O(1). The first attempt's algorithm was judged correct and efficient, yet the evaluator returned NEEDS_IMPROVEMENT. Its feedback covered error handling on an empty stack, type hints, missing docstrings and input validation for `push()`. The second generation added `IndexError` exceptions for an empty stack, type hints, docstrings and this type check:

```python
if not isinstance(x, int):
    raise TypeError("Input must be an integer")
```